The Claude Tag Stripe connector can be verified with one message. Go to a channel where the connector is on, start a new thread, and send:

```text
@Claude what can you access from this channel?
```

Claude replies with a list of what it can access from that channel. Stripe appears in the list once the connector is live.